An IT administrator at a property management company runs one Model Context Protocol (MCP) server with templates for leasing agents and for maintenance coordinators. Each group finds the other's entries clutter, and she is considering running two separate servers to keep the menus short.

One server is enough. The templates are MCP prompts, which clients discover with a `prompts/list` request. In specification version 2026-07-28, the set of prompts that a server returns MAY vary by the authorization presented on the request, for example by including only the prompts that the caller's granted scopes permit. This is allowed because credentials are per-request input and not connection state. Her server can check the credentials on each `prompts/list` request and filter on them. It must not filter on something remembered about the connection: the set MUST NOT vary per-connection or as a side effect of other requests on it.